**My server got `"action": "accept"` back from a URL elicitation, so the user has finished entering their key, yes?**

Not necessarily. In URL mode elicitation, the Model Context Protocol (MCP) feature that directs a user to an external URL, this result means only that the user consented to the interaction:

```json
{
  "action": "accept"
}
```

Under specification version 2026-07-28, acceptance does not mean the interaction is complete. The user's activity at the URL happens out of band, and the client is not directly informed of the outcome, so it has no completion status to report. Your server has to work out completion itself when the client retries the original request, using the echoed `requestState` or state it stored on its own.